One subtask per prompt is the rule that reduces inconsistency errors in scaled workflows built on Claude. A competitor analysis, for instance, can be divided into writing an overview, listing strengths and weaknesses, and proposing a strategic response. Each piece is smaller than the whole job and is handled by a prompt of its own. Splitting complex work into consistent subtasks like this, with separate prompts for the pieces, is the technique Anthropic calls chaining prompts.